# A Maintenance Calendar for a Project Planned with Skill 9

Planning does not end when the workflow of the scientific-problem-selection meta-framework (Skill 9, in Anthropic's bio-research plugin) is complete. Four files are kept as living documents, meaning that they stay in ongoing use: `Decision_Tree.pdf`, `Risk_Matrix.xlsx`, `Adversity_Playbook.pdf` and `Parameter_Strategy.pdf`. The Living Documents Protocol and the advice on personal reflection set the following rhythm.

**Every month**
- Update the Decision Tree; `Decision_Tree.pdf` carries a monthly schedule.
- Log adversities and the responses to them.
- Note new papers or competition.
- Adjust the timeline if needed.

**Every quarter**
- Review the Risk Matrix and mark the assumptions that have been tested; `Risk_Matrix.xlsx` is updated quarterly.
- Reassess impact.
- Check whether the Parameter Strategy is still optimal.
- Update the Integrated Plan to keep it current.
- For personal reflection, review the Decision Tree (Skill 5) and update milestones.

**Every year**
- Complete a full workflow review.
- Consider new projects with fresh Skill 1 ideation.
- Archive old project documents.
- Extract lessons learned.

**When events require it**

Some actions depend on circumstances instead of the calendar. After a setback, Skill 9 advises consulting the Adversity Playbook (Skill 6), and `Adversity_Playbook.pdf` is the file to consult in a crisis. A researcher who is stuck is advised to use Problem Inversion (Skill 7) and to revisit `Parameter_Strategy.pdf`.